Rafael's team reaches Claude through their AWS setup. He copied a bearer-token command from a friend to list the organization's key configurations, then realized that what he has are AWS access keys and a session token.

On Claude Platform on AWS, the beta List External Keys endpoint is called on a regional AWS host, and the request is signed with AWS SigV4 (AWS's request-signing scheme) using AWS credentials:

```bash
curl https://aws-external-anthropic.$AWS_REGION.api.aws/v1/organizations/external_keys \
    -H 'anthropic-version: 2026-10-21' \
    --aws-sigv4 "aws:amz:$AWS_REGION:aws-external-anthropic" \
    --user "$AWS_ACCESS_KEY_ID:$AWS_SECRET_ACCESS_KEY" \
    -H "x-amz-security-token: $AWS_SESSION_TOKEN" \
    -H "anthropic-workspace-id: $ANTHROPIC_AWS_WORKSPACE_ID"
```

The region appears twice, in the host name and in the `--aws-sigv4` string. The access key ID and secret go in `--user`, the session token goes in `x-amz-security-token`, and the workspace ID goes in `anthropic-workspace-id`. Rafael sets those five variables and gets back the external key configs, newest first.